**Q: Type definitions make my eyes glaze over. Could someone show me what an MCP server actually sends back as the result when a client reads a plain source file?**

Here is a `ReadResourceResult`, the result of a `resources/read` request in Model Context Protocol version 2026-07-28, for a Rust file:

```json
{
  "resultType": "complete",
  "contents": [
    {
      "uri": "file:///project/src/main.rs",
      "mimeType": "text/x-rust",
      "text": "fn main() {\n    println!(\"Hello world!\");\n}"
    }
  ],
  "ttlMs": 60000,
  "cacheScope": "private"
}
```

The single item in `contents` carries the file's `uri`, its `mimeType` and its `text`. The `ttlMs` value of 60000 says that the client should treat the result as fresh for 60,000 milliseconds after receiving it. With `cacheScope` set to `"private"`, a cached copy may be reused only within the same authorization context.